**Decision guide: which computer tools need a person's approval?**

In the beta computer toolset of the Claude Python and TypeScript SDKs, your `confirm` callable approves or refuses each call before your desktop driver runs it. It is handed the tool and the input, with no view of the screen. Buying an item or sending a message shows up as a plain `left_click`, `type`, or `key`. The policy therefore has to follow from the applications Claude can reach.

**If keystrokes are the concern,** ask about `type`, `key`, and `hold_key`, and approve the rest.

**If a click in a reachable application can buy or send something,** ask about the click tools too: `left_click`, `right_click`, `middle_click`, `double_click`, `triple_click`, `left_click_drag`, `left_mouse_down`, and `left_mouse_up`.

**If the task requires a terminal, run dialog, or launcher,** ask before both keyboard input and clicks. A focused terminal runs what Claude types, and clicking can start a program. Also isolate the desktop so commands go no further than the task needs. When the task has no such requirement, leave these programs off the desktop.

**If unlisted tools must not run unasked,** fail closed. A list of tools to ask about lets everything else through, future additions included. Invert it and auto-approve only the four tools that leave the desktop unchanged:

```python
from anthropic.tools.computer import BetaComputerConfirmContext

NO_EFFECT = {"screenshot", "zoom", "cursor_position", "wait"}


def confirm(context: BetaComputerConfirmContext) -> bool:
    if context.member in NO_EFFECT:
        return True
    return ask_user(f'Allow the "{context.member}" tool?')
```

`ask_user()` is your own prompt function that returns a boolean.